An events manager asks her developer why attendees cannot see the session inside the conference site. The developer is new to the project and is unsure whether the site really hosts the meeting in the page or only holds a link for joining.

That question is the first check in the Meeting SDK Web 5-Minute Preflight Runbook from the Zoom plugin for Claude. Under "Confirm Integration Surface", the runbook says to confirm that the integration is a Meeting SDK embed path for Web, "not REST `join_url` only". The developer therefore looks at whether the project embeds the meeting with Zoom's Meeting SDK or merely has a `join_url` from the REST side.

The same step carries a condition about wrapper platforms. The runbook names Web, React Native and Electron as wrappers and says they require extra runtime and bridge checks.